The checks on an SSH host are one of the causes that can keep a Code session in Claude Desktop on 3P from starting through a corporate launcher, the program an organization uses to start Claude Code. They apply to sessions on macOS and Linux hosts over SSH, where the launcher is named in the host's `managed-settings.json` file or `managed-settings.d` folder. Two topics fall under them: the version check on an SSH host, which the launcher has to pass, and a launcher that runs its own copy of Claude Code.